**Strong handling rules, and still no zero data retention**

It would be a mistake to read "held in memory, encrypted, never written to durable storage" as a promise of zero data retention (ZDR) on Claude Platform. One beta feature has all three properties, with a server-managed encryption key, and is nevertheless listed as "Not eligible" for ZDR. That feature is message threads, in which `/v1/messages` requests with `thread` have the API keep the conversation, system prompt and tools between turns.